The Ralph Wiggum technique, implemented by the Ralph Loop plugin, runs Claude in a loop with the same prompt until the task is complete. The plugin's listing in the Claude plugin marketplace names three kinds of work for which it considers the technique ideal. The first is well-defined projects with clear success criteria. The second is greenfield development, meaning projects built from scratch, with automated verification. The third is any task amenable to iterative refinement.